**Reference card: fields to read and set when async tools meet server-side calls**

On the Claude Messages API, async tools let an application reply to a slow custom tool call with a `tool_result` whose `status` is `"running"` and send the real result later. No separate beta header is needed. When the request also has server tools, the MCP connector, or programmatic tool calling, these fields determine what the application does.

**`id` and `tool_use_id`** (response blocks). Take the `id` of each `server_tool_use` or `mcp_tool_use` block and look for it as the `tool_use_id` of a later block in the same response. If there is no match, the call has no result yet, and sending the next request makes the API run it.

**`stop_reason`** (response). For a response with such an unmatched block:

| Value | Next request |
| --- | --- |
| `pause_turn` | Includes the response, followed by no `user` message |
| `tool_use` | Includes one `user` message that answers the response's `tool_use` blocks |
| Anything else, for example `max_tokens` | Omits the response from `messages` |

**`caller`** (`tool_use` block). A value that names code execution marks a call made by Claude's code through programmatic tool calling. Such a call can't be async. It takes a final result, which the code waits about 4 minutes to receive.

**`allowed_callers`** (custom tool definition). Omit it, or set it to `["direct"]`, on a slow tool. Either choice keeps Claude's code from calling the tool. Claude makes the call directly, and a direct call can receive a running result.

**`status`** (`tool_result` block). The value `"running"` makes a direct custom tool call async.